To see a real request travel through a Claude Enterprise MCP tunnel, have someone in your organization trigger one. They open their claude.ai connector settings, sign in to the connector with **Connect**, and ask Claude to use any one of its tools. You then have a 2-minute window in which to look for the call in the `mcp-proxy` log. This procedure is the tool call test.